**How many copies exist when a user drops a spreadsheet into a project message, and which one does a Compliance API delete reach?**

Think of two: the file the user uploaded and the project's own copy. In the new projects experience, attaching a file to a message in a project gives the project a copy of its own. Delete file, called with that attachment's current ID, removes the project's copy, and Delete project removes the project with its attachments. Either call can leave the user's original upload in place, so a successful response does not show that the spreadsheet upload is gone. Both endpoints are for Claude Enterprise organizations and require a Compliance Access Key with `delete:compliance_user_data`.